If the fifth speed change on a Claude API workload were tested on top of four earlier winners, its verdict would depend on what happened to be tried first. A measured latency search, which weighs many changes on an eval, avoids this. Once the sweep over models, effort levels and thinking settings is finished, every other planned lever is measured a single time against the current setup and never against the changes kept so far. That current setup is called the baseline.